A continuous-improvement lead wants a quarter's worth of past production records for Claude to work with, and her plant already has an automation account that moves data between apps. Using it here would be a mistake, according to the access ladder in the `custom-connector` skill of Anthropic's Claude for Manufacturing plugin. The ladder is normally worked in order, but it has one deliberate crossover: for bulk or historical data, skip Tier 5 (a Zapier or iPaaS bridge) and Tier 6 (screen-level automation) and go straight to Tier 7, a scheduled export. Pulling three months of production history through Zapier is slow, expensive and pointless when a nightly CSV does it properly. Tier 5 is for events, such as "a work order was created" or "a quality hold was raised", and Tier 7 is for volume. Her history belongs in an export.